An engineering director at a freight logistics company pays for Claude Code through the company's Claude Console organization. Every quarter she pastes screenshots into slides to show leadership what the spend buys, and she wants numbers that load into her own reports instead.

The Claude Code Analytics API, part of Anthropic's Admin API, is built for this reporting. Its daily aggregated records include sessions, lines added and removed, commits, pull requests and estimated cost per model. With them she can build an executive dashboard on development velocity, follow individual and team productivity over time, allocate cost by team or project, spot which users get the most value, and support an ROI case for wider adoption.

Her reporting job calls `https://api.anthropic.com/v1/organizations/usage_report/claude_code` with a Console Admin API key, passing `starting_at` for one day per request and storing each day's records to build the trend.